# Worked example: three expiries in Claude Desktop on 3P

Priya uses Claude Desktop on 3P. Her organization supplies inference tokens through a credential helper, an executable set in `inferenceCredentialHelper` that prints a token to stdout. The cache time, `inferenceCredentialHelperTtlSec`, is well above 120 seconds, and `inferenceCredentialHelperTimeoutSec` is 300.

**Case 1: expiry between turns.** Priya returns from lunch and sends a message in an open session. Claude Desktop inspects the cached credential's expiry, as it does before each turn, and finds it expired. A credential about to expire would be handled the same way. The app runs the helper, then sends her turn. She is not asked to sign in and does not restart the app. Had the cache time been 120 seconds or less, this check would have been skipped.

**Case 2: recovery in the middle of a turn.** Later the provider rejects her credential while a turn is in progress. The helper runs with the environment variable `CLAUDE_HELPER_CONTEXT` set to `mid-session-refresh`. Although the configured timeout is 300 seconds, this run is also capped at 20 seconds, which prevents a slow helper from stalling the turn. A silent path that needs 3 seconds fits easily, and one that needs 45 seconds does not fit.

**Case 3: mid-session re-runs switched off.** Suppose the helper can't run safely outside the `interactive` context, the one where a user started a session and is present. The administrator sets `inferenceCredentialHelperSilentRefreshEnabled` to `false`. Now Claude Desktop does not launch the helper during Priya's session. It retains the cached credential until the next session start and displays an expiry prompt to her.